`variants[].metrics` cannot override per-example scoring in a hillclimb state, the schema v2 JSON that the Claude API skill's eval report renderer consumes. The field holds metric values attached to a whole variant, but the renderer consults it only as a fallback. Once a metric id shows up in the `scores` of any example, the per-variant value for that metric is ignored, and the aggregate in `report.html` is computed from the example rows instead.